**Our team wants to try Spacefast in Claude. I'm assuming we have to link a Spacefast account before publishing anything. Correct?**

That is correct. The listing for the Spacefast plugin in the Claude marketplace tells users to connect their Spacefast account, and it gives two purposes for that connection: publishing, and managing the team's Spaces. "Spaces" is Spacefast's term, and it appears in many of the plugin's tool names, such as `archiveSpace` and `choose_space`. For your team, this means that adding the plugin to Claude goes together with connecting a Spacefast account when you want to publish work or manage the team's Spaces.